A warehouse keeper at a vegetable farm takes a fertilizer delivery in the morning, hands out two sacks at noon, and notices by evening that the shelf count is off and a reorder is due. Each of these events needs a record.

On a farm that runs AGRI, the cloud farm-management platform, she can ask Claude to make them through the agri-mcp.tcit.cl connector. For the shelf count, Claude can check stock and adjust inventory. For the delivery and the handout, it can issue goods receipts and consumption slips. For the reorder, it can raise and authorize purchase orders and invoices. All of this happens directly inside her AGRI environment. The connector requires an AGRI account, and because actions run with the connected user's permissions, Claude acts only with the permissions that her AGRI user has.